**How many credentials do I have to collect for a Zoom chatbot, compared with an app that just posts to Team Chat as a user?**

Five for the chatbot and two for the user-level app. The credentials summary in the Team Chat setup guide of the Zoom plugin, in Anthropic's `knowledge-work-plugins` repository, shows that the Team Chat API, used for user-level messaging, requires only the Client ID and Client Secret. The Chatbot API requires those two plus the Account ID, the Bot JID and the Secret Token. The first three sit under App Credentials → Development, the Bot JID under Features → Chatbot → Bot Credentials, and the Secret Token under Features → Team Chat Subscriptions.